Activities that belong to an account can go missing from Compliance API results even though the query succeeds. This happens whenever an Activity Feed request sent to Anthropic's `/v1/compliance/activities` endpoint filters by `organization_ids[]`, since such a request does not return them. For an organization's sign-ins and sign-outs, the approach that works is authenticating with a key restricted to the organization in question.